**Why `unstable_v2_*` names are missing after an Agent SDK upgrade**

A TypeScript project that moves to `@anthropic-ai/claude-agent-sdk` 0.3.142 loses the types `SDKSession` and `SDKSessionOptions`, and it can no longer call `unstable_v2_prompt`, `unstable_v2_createSession` or `unstable_v2_resumeSession`. All five names belonged to the V2 session API, which that release of the TypeScript Agent SDK took out and which is now unsupported. Descriptions of V2 apply only to codebases that remain on version 0.2.x or an older one.